`budget_tokens` belongs to extended thinking, the manual thinking mode found on earlier Claude models. On Claude Opus 4.6 that mode is deprecated. The model's supported mode is adaptive thinking, in which the model itself decides how much to think. A developer steers that decision through the effort parameter, whose default for Claude Opus 4.6 on the Claude API is `high`.